Configuration determines whether an organization using Anthropic's HIPAA-ready services under a Business Associate Agreement (BAA) can access a Covered Model as an Eligible Service. The term Covered Model refers to a Claude model, such as Claude Fable 5.2, that Anthropic has designated for additional safeguards. To learn which configurations qualify, a BAA customer consults the Help Center article titled "Covered Models under Anthropic's BAA."